An operations director at an investment bank is deciding which teams should try a credit data connection in Claude. Requests have come from lenders, risk staff, client bankers and research analysts, and he wants to know whose work the product is meant to serve.

Moody's Credit MCP is listed on the Claude marketplace for six uses: credit analysis, risk management, relationship management, ratings advisory, investment research and market analysis.

That list lets him sort the requests. Lenders assessing creditworthiness fall under credit analysis, and risk staff monitoring credit risk fall under risk management. Client bankers who evaluate credit health to inform engagement fit relationship management, while those aligning issuer details with ratings methodologies fit ratings advisory. Research analysts map to investment research when evaluating relative value and risk, and to market analysis when studying sector trends.